**Why a gateway sees a refused request again despite `x-should-retry: false`**

An LLM gateway may refuse a Claude Desktop on 3P request with `x-should-retry: false` and still receive it twice more, once identical and once stripped of earlier thinking blocks. A content filter that refuses without `dlp_request_denied` can cause this, and so can a rewritten provider error like the too-long error. It can happen with any model in Claude Desktop 18.19841.1 or later, when the request contained thinking blocks and the refusal was a `400` or `422` holding only the gateway's own text.